The Monk MCP server, which the Claude marketplace lists for interacting with the Monk Finance Platform, has four tools that concern invoices and conversations. Two are named for invoices alone, `get_invoice` and `list_invoices`. The other two have conversations in their names, `get_invoice_conversation` and `list_ar_conversations`. The full listing names ten tools.